Kwame produces an interview podcast over video calls and is commissioning a recorder app that captures the conversation locally. His co-hosts, who share the same account, might want it later, and he asks the developer how that changes the permissions.

Two of Zoom's classic OAuth scopes apply, as listed in the reference within the Zoom plugin for Claude. The scope `meeting_token:read:local_recording` "allows an app to view a user's local recording meeting token information". The scope `meeting_token:read:admin:local_recording` "allows an app to view an account's users' local recording meeting token information". Both are associated with the same API, Get a meeting's join token for local recording. For Kwame alone, the developer requests the first scope. If the app is to cover the account's users, including the co-hosts, the admin version is the one whose description matches.